Priya is reviewing the files of a Claude plugin before her team adopts it, and she is recording the settings at the top of each skill file. For the skill that handles broken Zoom builds, she wants to know exactly what it declares about users invoking it.

In the partner-built Zoom plugin from the GitHub repository anthropics/knowledge-work-plugins, the debug-zoom-integration skill sets `user-invocable: false` in the frontmatter of its SKILL.md. Frontmatter is the block between the two `---` lines at the start of the file:

```yaml
---
name: debug-zoom-integration
description: Debug broken Zoom implementations quickly. Use when auth, webhooks, SDK joins, MCP transport, or real-time media workflows are failing and you need to isolate the layer before proposing a fix.
user-invocable: false
---
```

Priya should keep this skill apart in her notes from `/debug-zoom`, which the plugin's README lists among its explicit slash workflows and which has its own file, `skills/debug-zoom/SKILL.md`.